Body injection is off by default for an environment-variable vault credential created in the Console for Claude Managed Agents. The API differs, enabling both header and body when `injection_location` is omitted. With the Console default, an API that reads its key from a form or JSON field gets the literal placeholder (the opaque stand-in for the secret) and responds with its own authentication error. Tick body injection in the Console form, or `POST` the credential with:

```json
{ "injection_location": { "body": true } }
```